**I assumed `claude -p` would halt if my project's settings file is broken. My job ran anyway. Is that expected?**

Yes. A `claude -p` run in Claude Code shows no dialog for broken settings. It skips a broken user, project, or local settings file, or the broken values in it, and carries on with the rest. The exception is a managed settings document, meaning one your organization deploys, that can't be parsed; the skip-and-continue behavior doesn't apply then.

The run does report what happened. With the default `text` output format, stderr lists what didn't load and what was skipped, so check that stream in your job's logs. Afterwards, run `claude doctor` from your terminal to see what was dropped.